Adaeze leads a small mobile team. One engineer complains that Claude Code asks "are you sure" about changing models only some of the time, and another wants the question either always or never.

The prompt follows a rule tied to the prompt cache, the stored processing of the conversation so far. Each model has its own cache, so a switch makes the next request read the whole history with no cache hits. When someone runs `/model` at the terminal, Claude Code asks for confirmation only when two conditions hold together: the cache is still warm (entries expire after a period of inactivity), and the new model didn't produce the last response. Otherwise it doesn't ask.

For consistent behavior, Adaeze's team can use a PreModelSwitch hook, which can either require this confirmation or skip it.